**Capping effort in Claude Code across providers**

An administrator or developer who wants to stop Claude Code sessions from going above a certain effort level, whether they run on Bedrock, Vertex, Foundry or any other provider, has had a setting for it since September 9, 2026. Claude Code 2.1.267 introduced a maximum that blocks higher levels while leaving lower ones selectable. Different models can get different ceilings by configuring it under `modelSettings`, or it can be written as a top-level entry. The setting is named `maxEffortLevel`.